Trace records for a hotel booking assistant scroll past in a developer's terminal, and she has been pasting them into team chat by hand. The team wants them in its monitoring dashboard, next to the rest of the booking flow.

The terminal output comes from a console exporter. In OpenTelemetry tracing with the Anthropic SDK, the SDK emits spans (trace records of its requests) inside the application, and the application's exporter decides where they are delivered. To reach an observability platform, she replaces the console exporter with an OTLP exporter that points to that platform.

Her app uses the Anthropic Python SDK, so the class to swap out is `ConsoleSpanExporter`. Her Claude calls are untouched, because the SDK uses the tracer provider, the span-creating object, that the app registers. The OpenTelemetry project's Python exporter docs describe the OTLP setup.